**Q: My Cowork prep sheets read like meeting summaries. I already know what happened. How do I word the prompt so Claude gives me something to act on?**

Two phrases change the output in Claude Cowork. First, ask for "the two or three asks I should make." That shifts the sheet from a recap to a plan, so you walk in knowing what you need to land before the call ends. Second, ask for the likely objections "with our response." Claude then pairs each expected pushback with the line you'll use, drawn from what has already worked in the call transcripts. Together they read: "the two or three asks I should make on this call, and the likely objections with our response."